**Q: Brand new to Claude Desktop here. A friend says there's a catalog of add-on tools I can just click to install. Where do I find it?**

Your friend means the directory of desktop extensions, which are one-click packages that install local MCP (Model Context Protocol) servers on your computer. To add one:

1. Open Settings > Extensions in Claude Desktop.
2. Click "Browse extensions" to see the directory of Anthropic-reviewed tools.
3. Pick the extension you want and click "Install".
4. Fill in any settings it requires, such as an API key.

Nothing else needs switching on afterwards, because the extension becomes available in your conversations automatically.